`OTEL_RESOURCE_INCLUDE_HOST=1` tells Claude Code to add the machine's name and ID to its OpenTelemetry export as the resource attributes `host.name` and `host.id`. Both attributes are left out by default. Turning them on affects privacy, since a host name often contains a person's name and `host.id` is a lasting identifier for the machine. When the variable is set in managed settings, Claude Code shows users no notice, so the administrator should tell them.

```bash
export CLAUDE_CODE_ENABLE_TELEMETRY=1
export OTEL_RESOURCE_INCLUDE_HOST=1
```